`Claude PR Steward stopped watching this pull request because several of its requests to the model were declined` tells you that Claude Code's PR Steward stopped on a GitHub pull request so that it wouldn't keep sending requests that were being declined. Finish the remaining work yourself, or start PR Steward again if the comment says how. A new session is billed as usual, and it can also stop if its requests keep being declined.